**What the health flag can and can't tell a monitor**

An on-call engineer for a code-review bot wants an alert when the company's Google Cloud Storage bucket stops accepting data from Claude Platform. He plans to poll a single true-or-false field and page someone when it flips.

Such a field exists, but it isn't enough alone. The bucket is customer-owned storage in Enterprise Frontier Safeguards (EFS), a beta offering that keeps Sealed Safety Data in your own cloud account. The Admin API's External Storage, Anthropic's record of the bucket, has `status.healthy` when `status.type` is `available` or `active`. It says whether the bucket passed its latest check, and `false` shows as **Failed last check** in the Claude Console.

The weakness is that `healthy` can stay `true` after the bucket stops working. His monitor should also watch for new objects under the bucket's `slab/` folder, which show that Sealed Safety Data arrives.